Months ago, an administrator at a logistics firm set spending caps for the staff's use of Claude and hasn't touched them since. Now the firm is moving to unified Claude, and the CFO asks whether the bill will look the same.

Claude Enterprise pricing stays usage-based with unified Claude, so the amount spent depends on how members use Claude. What changes is how much Claude can do in a single conversation, because chat and Claude Cowork are now combined. Depending on the task, agentic work, where Claude runs code or works with files and returns finished work, can consume more tokens than a quick chat. Spend may therefore change. The existing spend controls date from when chat and Cowork were separate, so the administrator should revisit them now. Changing spend controls takes the Owner or Primary Owner role.